Australian and New Zealand businesses that want insights and actions grounded in the financial and operational records they rely on are served in Claude for Small Business by MYOB, according to a partner statement. Accepting payments, converting currencies to pay global suppliers, and managing cash flow through simple prompts are attributed in another statement to Airwallex. Building a website and managing a business from the same place is what a third partner statement claims for the website builder and business platform from Wix.